A university library set up an MCP tunnel in claude.ai some time ago so that Claude could search its catalog server. Now the tunnel's certificate authority (CA) needs replacing, and the systems librarian finds that the tunnel's page lacks a section she expected to see.

That can mean the tunnel dates from the research preview. Any one of three signs on the tunnel's page in claude.ai identifies such a tunnel: a **Beta** badge, a **Beta token**, or the absence of a **Connect tokens** section.

For a research preview tunnel, the Claude Enterprise CA replacement procedure is not the place to start. Read the guidance titled "Upgrading from research preview" first. The librarian's page has no **Connect tokens** section, so she goes through that upgrade guidance before touching the CA.